**Q: Is there a way to get London Stock Exchange Group market data into Claude, and is it live or delayed?**

Yes. The Claude marketplace on claude.com has a listing titled "LSEG" with an "Add to Claude" option. It describes the LSEG Connector, where LSEG stands for London Stock Exchange Group. On timing, the listing says the connector "provides real-time access to LSEG's comprehensive financial market data ecosystem, spanning across asset classes and domains." So by the listing's own account the access is real-time, and the coverage is not confined to one asset class. Its tagline makes the same point about breadth: "Access best in class data & analytics across a broad spectrum of asset classes."